**Q: My agent harness swaps tools in and out between turns and sometimes rewrites old messages to keep things tidy. It works on Claude Opus 5.5. Safe to move to Claude Opus 5.6?**

Don't assume so, because that pattern is one Anthropic flagged. The release notes of December 21, 2026 warned that code written for Claude Opus 5.5 can break on Claude Opus 5.6 (`claude-opus-5-6`). The example given was code that edits a conversation's system prompt, its tools, or its earlier messages, and your harness does two of those three things. Those edits were offered as examples, so other code may be affected too. Anthropic told developers to work through the Claude Opus 5.6 migration checklist before switching, and that is the place to start.